A research associate running 96-well plates wants each absorbance reading to keep a record of which specimen, well and plate it came from after conversion to Allotrope Simple Model (ASM). The Field Classification Guide of the instrument-data-to-allotrope skill (bio-research plugin, anthropics/knowledge-work-plugins) puts these fields in the nested `sample document`, which describes what was measured. Sample ID, name and batch go there directly. The well position goes in its `location identifier`, and the plate barcode goes in its `well plate identifier`. Source and destination locations also belong there, written with prefixes such as `source well location identifier`. Placing these fields straight on the measurement breaks schema compliance, according to the guide.

```json
{
  "measurement identifier": "TEST_001",
  "sample document": {
    "sample identifier": "Sample_A",
    "location identifier": "A1",
    "well plate identifier": "96WP001"
  },
  "absorbance": {"value": 0.5, "unit": "(unitless)"}
}
```